When a build fails, backend developer Noura already knows what she wants done before she opens any tool. Her routine has been to launch Claude Code, wait for the prompt, and then type the request. Both steps fit in one shell command. Running `claude` alone starts Claude Code in interactive mode, meaning a session where she types prompts. Adding a quoted task after the command, in the form `claude "task"`, starts the same interactive mode with that text as the initial prompt:

```bash
claude "fix the build error"
```

Noura runs either form from her terminal in the project directory. The plain `claude` command suits times when she has no opening request in mind, and the quoted form suits times when she does.